Problems with the Anthropic Terraform provider, which is in beta, are reported by opening an issue on GitHub in `anthropics/terraform-provider-anthropic`. If the trouble involves an API error, the provider's output already has what the report needs. It shows what the API said, what type of error it was and which endpoint was involved, plus the one detail that you should put in the issue: the request ID.